If a tool fails while a Claude SDK is running it, the model is the one that hears about it, through a tool result marked `is_error`. The shared SDK rules do not count that kind of failure as a failure of the SDK itself. The component that passes the result to the model is the tool runner, as described in the contributor file CLAUDE.md of the anthropic-sdk-typescript repository.